**A regular expression the user must copy mid-task**

Halfway through a long tool-using turn, Claude Sonnet 5.6 might need to hand the user a regular expression character for character. Relying on the progress update, the beta `thinking` block with Claude's note before a tool call, would not deliver it, since the Claude API returns a summary of that note. For exact text like this or any other code, give Claude a tool that sends the user a message.